**Claude Desktop on my Ubuntu machine won't start sessions and tells me to reinstall Claude. I reinstalled twice and nothing changed. What am I missing?**

Check the mount options of the file system that holds `~/.config/Claude-3p`. Claude Desktop on third-party (3P) on Linux must be allowed to run programs from that folder. If the folder sits on a file system mounted with `noexec`, sessions can't start.

In that situation the app tells you to reinstall Claude, but reinstalling doesn't help, which would explain your two failed attempts. The fix is to allow programs to run from `~/.config/Claude-3p`. Administrators preparing devices for the offline Linux package should check this mount option as part of the storage check, before they install.